**What Claude's memory keeps and what it leaves out**

In the Claude apps, memory is a set of individual topics that Claude saves as you chat and uses in later conversations. What you tell Claude falls into three tiers.

The first tier is everyday context, which Claude remembers because it helps with your work. It covers your role, projects, and professional context; the people and places in your work and life; your communication preferences and working style; your technical preferences and coding style; and the details of projects and ongoing work. Anthropic applies safeguards to memory and runs evaluations on it to help keep users safe.

The second tier is personal or sensitive subject matter, such as health, race, ethnicity, religious beliefs, politics, gender identity, and similar areas. By default Claude doesn't store these topics. A person who would rather not keep re-explaining them can opt in by turning on **Include sensitive topics in memory** in Settings > Your Claude, or in Settings > Memory in the older Settings layout. There is a second way in: the first time Claude declines to save a memory because it referenced a sensitive topic, it shows a one-time notice in the chat, and the setting can be turned on from there.

The third tier can't be unlocked. Government ID numbers, criminal history, financial account numbers, and immigration status are among the items never saved, even on a direct request, and Claude says so when it can't save something for this reason.

One further exclusion applies to a whole conversation instead of a subject. Once Claude has used your linked accounts in Personal Finance during a chat, it is designed to save nothing from that chat to memory and not to search that chat later.